**Q: I've been burned by AI slide tools that give me charts I can't edit. If I build variance slides in Claude Cowork, do I get a proper PowerPoint in our layout? Our template lives in a shared Drive folder, if that matters.**

You get a real .pptx. With the Microsoft 365 connector, Claude Cowork reads the variance workbook and writes a PowerPoint file with editable charts and your master layout. The shared folder is handled by a second connector: Google Drive pulls last quarter's deck and the brand template from your shared FP&A (financial planning and analysis) folder. Set up both under Customize → Connectors in Cowork, where you control permissions and access.